To save hardware, a two-person fitness-app company considers running an agent's worker on the same workstation that hosts their self-hosted Claude Managed Agents quickstart stack and their personal files. They assume the agent stays inside the folder they give it.

It doesn't. A worker started with `ant beta:worker poll` hands the agent an unrestricted shell that runs as the user who launched it. The agent's commands can read everything that user can read and reach anything that user can reach. On the machine running the quickstart stack, that includes the keys in `.env`.

Three precautions apply:

- Keep the server API key off machines that run workers.
- Run workers in a container or VM that holds nothing needing protection.
- For a local experiment, prefer a disposable machine.

The shared workstation fails these checks, so the pair spins up an empty VM.